**Q:** I use `plan` mode as my cautious mode in Claude Code, so with sandboxing on it will always ask before a command reaches a new host. Only `bypassPermissions` skips that prompt, yes?

**A:** Not always. With Bash sandboxing on, a command in `plan` mode can connect to a host you haven't allowed if `bypassPermissions` mode is available. Otherwise, you're asked.

In `bypassPermissions` mode itself, a command can connect to such a host with no network prompt. An unsandboxed command can also run with no permission prompt, apart from actions that no mode auto-approves. These behaviors hold in both sandbox modes, even with an empty list of allowed domains. A denied domain, the `strictAllowlist` setting, or the managed `allowManagedDomainsOnly` setting can refuse a host before either mode sees it.